**`send_query()` in the chief of staff example**

`send_query()` is a function in `chief_of_staff_agent/agent.py`, the file in which the Claude Cookbook's chief of staff example wraps its Python Claude Agent SDK agent loop. It belongs to the example and is imported from there. It takes four parameters: `prompt`, `continue_conversation`, `permission_mode` and `output_style`. The system prompt, max turns, allowed tools and working directory are set in the agent file.

```python
from chief_of_staff_agent.agent import send_query

result, messages = await send_query(
    "/budget-impact hiring 3 senior engineers. Save your insights by updating the 'hiring_decision.md' file in /output_reports or creating a new file there",
    # permission_mode="plan",
    output_style="executive",
)
```